The worked example in the supplier-bid contract of Anthropic's claude-for-manufacturing plugin is written in YAML and uses made-up companies and sample data. It covers black oxide for part PN-4471-B Rev 2, sourced because quote EH-RFQ-0912 needs it. The first bid, from Example Finishing, is conforming and has an empty `fields_missing` list. The second, from Example Metalworks, is off-format, with null unit prices and ten entries in `fields_missing`. A selection record then awards the conforming bid with `po_raised: false`. The off-format bid includes:

```yaml
conformance: off_format
restatement_requested: true
```